The terminal shows `baa_confirmation_required`, and the developer of a restaurant menu costing tool is tempted to tweak the payload and send it again. He was using the Claude Platform Admin API to connect a catering company's own bucket to the workspace that already serves it. That workspace is a linked workspace, one tied to a single customer's user profile.

This call is the bucket-attach step of turning on Enterprise Frontier Safeguards (EFS), and the response has a defined next move. When the request returns `baa_confirmation_required`, the platform creates a new linked workspace for the customer instead, and it does so in the Claude Console. For the menu costing tool, the work shifts away from the old workspace and the script: the developer opens the Claude Console and creates a new linked workspace for the catering company there.